Before a team demo, Mei wants to test the document search behind her engineering wiki bot. She needs a rough idea of how long the test will run, how many model calls it makes and whether she will see progress along the way.

The recorded Level 3 retrieval evaluation in the Claude Cookbook's retrieval augmented generation guide (July 2024) is a useful yardstick. It covered 100 questions at roughly one question per second, with one Claude re-ranking call per question. Every 10 items it printed running averages of precision, recall and MRR (mean reciprocal rank):

```text
Processed 20/100 items. Current Avg Precision: 0.4333, Avg Recall: 0.7250, Avg MRR: 0.9667
```

That run used Claude 3 Haiku for generation and Claude 3.5 Sonnet as judge, while the Python code names `claude-haiku-5-5`, so Mei should expect different metric values. Full evaluations may also hit rate limits, depending on usage tier.